When a request to Claude in Slack stalls or fails before Claude has done anything with it, the question for a Claude Tag admin is whether trying again is enough. Often it is, because several of these failures are temporary and disappear on a second attempt. Those that aren't temporary trace back to one of two things: available capacity to run the session, or how its environment is configured. Failures at this early stage are called session start errors.